Priya is drafting a founding document for a new Model Context Protocol (MCP) collaboration group. Her first version only says what the group hopes to do, and a reviewer asks where its work stops and who else touches the same ground.

The Scope section of the charter template in SEP-2149 (MCP Group Governance and Charter Template, a Final process proposal created 2025-01-15) answers both questions. It has three parts:

- **In Scope**: the group's responsibilities, enumerated.
- **Out of Scope**: explicit statements of what is not within the group's purview, written to prevent mission creep.
- **Related Groups**: other Working Groups or Interest Groups whose work intersects, plus the nature of each overlap.

Priya rewrites her draft under those three headings. SEP-2149 is kept as a historical record of the accepted design, so she also checks the current MCP specification for later changes.